How does a developer on Managed Agents send one sub-task to a cheaper model without invalidating the main loop's prompt cache? Changing the session's model is ruled out, since a mid-session model switch breaks the cache. The general Claude API answer is to spawn a subagent on the cheaper model and keep the main loop on the model it started with. In Managed Agents, that subagent takes the form of an entry in the `multiagent` roster.